**Q: I'd like to eyeball the telemetry on my laptop before deploying. Can I set `OTEL_METRICS_EXPORTER=console` with the Claude Agent SDK and watch it print?**

Don't use `console` as an exporter value when running through the Claude Agent SDK, for metrics, logs, or traces. The `console` exporter writes telemetry to standard output, and the SDK uses standard output as its message channel with the Claude Code CLI.

Set your exporters to `otlp` instead. For local inspection, run an OpenTelemetry Collector on your machine and point `OTEL_EXPORTER_OTLP_ENDPOINT` at it. After a task completes, the collector's logs let you check for the incoming spans, metrics, and log events.